The GLP-1 T cell project, which would engineer a T cell to produce glucagon-like peptide-1, is the over-constrained example in the Parameter Fixation Strategy skill of Anthropic's bio-research plugin. Two parameters are fixed, GLP-1 delivery and T cell engineering, and the skill judges the result a poor technique-application match. Its solution is to unfix one: fix delivery and float the cell type so better options emerge, or fix the T cell and float the payload so better applications emerge.